**Cloud review for code hosted on GitHub Enterprise Server**

Developers whose repository lives on a GitHub Enterprise Server instance can't point Claude Code's cloud review at a pull request number, since reviewing by PR requires a `github.com` repository. They can still have the work reviewed as a local branch. Leaving off the PR number and entering only `/code-review ultra` starts a branch review with ultrareview, the research preview feature that runs reviewer agents in a cloud sandbox.